**Q: I've always treated 429 as "slow down and try again." But our Claude API job has been getting 429s even after I cut traffic to almost nothing. What am I missing?**

That assumption covers only one of the two meanings. On the Claude API, a 429 `rate_limit_error` can mean that you sent too many requests, or that a monthly spend cap was reached. The first kind is retryable. The spend-cap kind is not.

Both causes share the status code 429 and the error type `rate_limit_error`, so those two values alone don't tell you which one you hit. Since your errors persist at very low traffic, check whether a monthly spend cap applies and has been reached. Your retry logic should exclude the spend-cap 429 from the errors it repeats.